**Foundry users: can link creation sit next to our inference calls?**

*We run Claude through a Microsoft Foundry deployment hosted on Anthropic. I planned to send the Verification Portal link request to Foundry too, to keep everything in one place.*

That plan won't work, because Microsoft Foundry doesn't offer `POST /v1/user_profiles/{id}/action_urls`, the endpoint that creates an enrollment link for a user profile.

With a Foundry deployment hosted on Anthropic, create the link from the Claude API organization that created the user profile. Put the profile's ID in the path and set `action.type` to `enroll_end_user` in the body. The response's `url` is what you give the end customer, who opens it to link the profile to their own Anthropic organization in the Verification Portal.